Gabriel, an operations engineer, leaves Claude Code working in the background. He wonders what becomes of a background session once the task it had scheduled no longer exists, and when a background agent interrupts him with a permission request, he wants a quick way to halt them all.

Claude Code 2.1.290 answers both. Background sessions whose scheduled task is gone now move to Completed about 20 seconds later, and they can be updated or shut down when idle. Gabriel can expect that short delay before the status changes.

Permission prompts from background agents were improved in the same release to show the Ctrl+X Ctrl+K shortcut. That shortcut stops all background agents, and the prompt itself now reminds him of the keys.